**Board game rules, answered before the turn ends**

Players ask a board game companion app quick questions such as whether a card can be played twice. To speed up replies and trim the bill, the developer sends `thinking: {"type": "disabled"}`, but the chosen Claude model has thinking always on. The Claude API returns a 400 `invalid_request_error`:

```text
"thinking.type.disabled" is not supported for this model. Use "thinking.type.adaptive" and to minimize thinking, set "output_config.effort" to "low".
```

He should remove the `thinking` field, which is spelled `Thinking` in the C# and Go SDKs. Leaving it out selects adaptive thinking. The control for cost and latency is the effort level, and the message recommends `low` for the least thinking:

```json
{"output_config": {"effort": "low"}}
```

Claude Mythos Preview, also always on, words its message differently, but the fix there is the same.